**Q: Couldn't an MCP server just point to its card with a Link-style response header?**

It could work, and SEP-2127 (created 2026-01-21) says as much. That proposal defines MCP Server Cards, static documents that describe a remote Model Context Protocol server so clients can discover it before connecting. Its authors considered advertising card locations in HTTP headers, similar to Link headers.

The drawback is ordering. To see such a header, a client has to send an HTTP request to the server's main endpoint first, and that eliminates many of the benefits of pre-connection discovery. The accepted design instead reserves `<streamable-http-url>/server-card` as the recommended card location and lets an AI Catalog, published at `/.well-known/ai-catalog.json`, link to or embed cards for a domain.